Tools in the C# Model Context Protocol (MCP) weather quickstart call the National Weather Service API through an `HttpClient client` parameter, using relative paths such as `/alerts/active/area/...`. The base address `https://api.weather.gov` and the User-Agent values `"weather-tool"` and `"1.0"` are configured once, in `Program.cs`, which imports `System.Net.Http.Headers` for `ProductInfoHeaderValue`. The registration call that holds this setup is `builder.Services.AddSingleton(_ => { ... })`.

```csharp
builder.Services.AddSingleton(_ =>
{
    var client = new HttpClient() { BaseAddress = new Uri("https://api.weather.gov") };
    client.DefaultRequestHeaders.UserAgent.Add(new ProductInfoHeaderValue("weather-tool", "1.0"));
    return client;
});
```